A seed bank's inventory tools separate viewing stock from changing it, and the developer needs tokens that say which one an agent may do and which server the token is for. The tools are on an MCP server, the agents run on self-hosted Claude Managed Agents, and Keycloak accepts the deployment's workload authorization grants.

In the realm, every MCP server scope becomes a client scope with the scope's name. For each one, the developer does the following:

- On **Settings**, turns on **Include in token scope**.
- On **Mappers**, adds an **Audience** mapper with the MCP server's URL in **Included Custom Audience**.
- On **Scope**, assigns the scope's realm role, since a scope with no role goes to every agent.

The client scope is then added to the deployment's client as optional. The developer repeats the routine for both of the server's scopes, and again for any new scope.